**"Runs a pinned npx or uvx package"**

**Runs a pinned npx or uvx package** is a Claude plugin directory finding that holds a plugin for a reviewer, even when the plugin meets every other check. It appears when a package launcher, meaning a command such as `npx` that downloads a package and runs it, runs a registry package pinned to an exact version. It also appears for `uv run` with `--locked` or `--frozen`. The reason for the hold is that the package's own dependencies resolve at install time.